`S3Upload` is a tool class name that the Anthropic Java SDK converts to `s3upload`. During the conversion from camel case to snake case, the SDK inserts an underscore before an uppercase letter only after a lowercase letter, or between an uppercase letter and a following lowercase one. The `U` here comes after the digit `3`, which fits neither case, so it is simply lowercased. Claude's calls to this tool carry `s3upload`, and code that checks `toolUseBlock.name()` has to compare against that spelling.